**Q: My reading is that a "medium" suggestion from skill-creator's Post-hoc Analyzer is a real improvement that still might not flip who wins. Have I got that right?**

Yes. The Post-hoc Analyzer in the skill-creator plugin gives every improvement suggestion one of three priority levels, and the top two are defined by the blind comparison that the skill lost. A high suggestion would likely change the outcome of that comparison. A medium suggestion would improve quality but may not change win/loss, which matches your reading. A low suggestion is nice to have and offers only a marginal improvement. The level appears in the `priority` field of each suggestion in the analyzer's JSON output.